**Q: How can I tell that the egress lockdown on my Claude Code self-hosted runners is really working?**

Run the egress check script. The runner egress rule, which limits what runners behind the self-hosted Agent Proxy (public beta) can reach, works when each line of the script's output prints `PASS`.

One run at setup isn't enough. Run the script after you first apply the rule, again after you reopen direct access to the Anthropic API, and again after you close that access. This applies to both forms of the rule: nftables on a Linux VM and the NetworkPolicy on Kubernetes.